The chat, file, and project endpoints of the Compliance API return the underlying chats, files, and projects held in claude.ai organizations, the organizations where users chat and store content. They serve Claude Enterprise data only and require a Compliance Access Key with the relevant scope. For Claude Enterprise organizations, the API also exposes the effective settings in force for each organization.